**The `messages` list carries follow-up questions (Claude API, Python SDK)**

The `messages` list is the conversation history sent with each Claude API request. In an agent that combines thinking with tools, it also holds the thinking blocks from earlier responses, provided each response was appended whole. A follow-up question therefore needs only a new user message on that same list:

```python
messages.append({"role": "user", "content": "How about MUG-9? Can both share one order?"})
```

After that line, run the tool loop that handled the first question: send the request, append the response, return tool results, and repeat until no tool is called. The tool definitions, system prompt and thinking settings stay the same.